Running several Claude Code conversations in parallel in the Claude Desktop Code tab is manageable from the keyboard on macOS. To step forward or back through sessions, use Cmd+Shift+] for the next and Cmd+Shift+[ for the previous, or switch with Ctrl+Tab and Ctrl+Shift+Tab. To remove the focused session from split view, press Cmd+Ctrl+W. Opening a fresh session takes Cmd+N, and closing one takes Cmd+W. On Windows and Linux, new session is Ctrl+N, close is Ctrl+W, and leaving split view is Ctrl+Alt+W.